A team building an automated code-refactoring agent wants an alert for when long runs stop reusing their earlier context, and needs a realistic threshold.

Production figures for prompt caching on the Claude API offer one. Prompt caching stores a repeated prompt prefix, and input tokens divide into cache reads, cache writes and uncached tokens. Among first-party agent loops that used caching in the 14 days ending August 23, 2026, about 72% of coding organization-days (one organization's usage on one day) read 80% or more of their input tokens from the cache.

Deep into a run the share was higher. In a six-hour sample, coding requests with 25 or more prior tool calls split 92% read, 7% write and under 1% uncached. The team can compute its own split from each response's `usage` fields, flag days below 80%, and compare late-run requests with the 92% figure.